**Method surface of Zoom Virtual Agent on the web**

The method surface for Zoom Virtual Agent on the web is the list of methods in the virtual-agent skill of the Zoom plugin, a partner-built Claude plugin in the anthropics/knowledge-work-plugins repository. It contains eight methods:

```
close()
endChat()
hide()
show()
ChangeCampaign(id, channel?)
updateUserContext()
waitForInit()
waitForReady()
```

Of the eight, only `ChangeCampaign` is shown with arguments: an `id` and an optional `channel`.